**Watching a plugin hook run in Claude Code**

Proof that a plugin hook runs in Claude Code comes from triggering its event on purpose and looking at what was recorded. Suppose the hook is registered for `PostToolUse`: with debug logging switched on, have Claude edit a file. Then look for the hook's entry, since any hook that executed is listed together with its exit code. The place to read that entry is the debug log.